Keeping a WhatsApp Business contact list in order involves labeling, assigning moderators, pinning, archiving and blocking, and Claude can do each through a dedicated tool. The tool names are `assign_label`, `assign_moderator`, `pin_contact`, `archive_contact` and `block_contact`. They are part of the LetsBot connector, listed in the Claude marketplace for users of the LetsBot platform.